A junior developer writing his first Claude API usage script looks for token counts at the top level of the JSON, finds none, and also cannot see where to get a date for his chart's axis.

The response from the `usage_report/messages` endpoint of Anthropic's Admin API is nested in two layers. The `data` field is a list of time buckets, each covering one slice of the requested range, such as a day when `bucket_width` is `"1d"`. Every bucket has a `starting_at` timestamp and a `results` list, and the token counts are inside those results. The first ten characters of the timestamp give the date. In Python, with `response` holding the parsed JSON:

```python
for bucket in response.get("data", []):
    date = bucket["starting_at"][:10]
    for result in bucket["results"]:
        print(date, result.get("output_tokens", 0))
```

Fetching the report requires an Admin API key from the Claude Console, in the format `sk-ant-admin...`.